**One person, one group or one meeting: three Humantic AI skills compared**

Seven sales skills ship with the Humantic AI plugin for Claude: buyer-read, buying-committee, expansion-play, meeting-prep, prospecting, pursuit-plan and sales-email. They use the plugin's Humantic AI connector, which connects to mcp.humantic.ai. Three of the seven deal closely with the people on the buying side, and they differ in what they take as their subject. The table follows the plugin's listing.

| Skill | Subject | What it covers |
|---|---|---|
| buyer-read | One specific person | How they communicate, what drives them, how to approach them |
| buying-committee | The group that decides on a deal | How each person thinks, where they will agree and clash, who to approach in what order, how to equip a champion, who is missing |
| meeting-prep | One specific sales meeting | Who is in the room, how each person takes information, what changed at the account, the ask |

The buyer-read skill is for the period before a seller reaches out, calls or pitches. It fits questions like "how should I approach them" and "who is this person".

With buying-committee, the scope widens from an individual to everyone who decides on the deal. The skill both maps that group and manages it.

A single event anchors meeting-prep. The skill organizes the seller's preparation around the one outcome that the meeting has to produce.